A biostatistician joining a trial team is handed the numbers chapter of the protocol and asks what it has to accomplish and which references to consult.

In the NIH/FDA protocol template in Anthropic's clinical-trial-protocol skill (anthropics/healthcare repository), this is Section 9, "Statistical Considerations". No text goes directly under that heading; it belongs under the subheadings. Those subsections should describe the statistical tests and analysis plans, and indicate how the study will answer the most important questions "with precision and a minimum of bias, while remaining feasible".

The template names two references where many of the elements can be found. One is the International Conference on Harmonisation (ICH) Guidance for Industry E9, "Statistical Principles for Clinical Trials". The other is the CONSORT statement, which describes standards for improving the quality of reporting randomized controlled trials.